**Budgeting an overnight codebase port**

Porting a municipal billing system to a new language is the job a consultancy has taken on, and it wants an agent that keeps editing, testing and taking notes all night. The lead developer needs a model suited to long work, plus a cost estimate.

Claude Opus 5.6 fits. Anthropic launched it on December 21, 2026, built for long-running agentic coding and knowledge work. Its model ID is `claude-opus-5-6`. The launch price was $4 USD per MTok (million tokens) of input and $20 USD per MTok of output, so a run with 3 MTok in and 1 MTok out comes to $32.

The model requires 30-day data retention unless the organization is eligible to use it with zero data retention (ZDR). If the consultancy uses ZDR or a cloud platform, it needs to check that it meets the data retention requirement.